**Q: I'm using someone else's MCP server with Claude Code and got `The server's response is not a valid MCP response, so it was not read`. What should I do about it?**

Two things. First, before retrying, check whether the request actually ran. Claude Code didn't read the reply because it wasn't a valid MCP (Model Context Protocol) response, so you have no confirmation either way, and the server may already have done the work. Look at whatever the request was meant to change and see if it changed. Second, report the error to the author of that MCP server, since the invalid response came from their server.